**The `auth` object in List Bundle Credentials**

`auth` is a field on the credential in the example response of List Bundle Credentials, a beta Claude Tag endpoint of the Claude API. In that example its `type` is `"bearer"`, and its `headers` array has one entry that gives only a header name, `Authorization`. No secret value accompanies the name.

```json
"auth": {
  "headers": [
    {
      "name": "Authorization"
    }
  ],
  "type": "bearer"
}
```